**Does claude-code-playground have a hook that scans CLAUDE.md for rules better enforced as hooks?**

It was announced there but not listed as available. The README in the `claude-code/hooks/` directory of the GitHub repository anthropics/claude-code-playground put exactly this under the heading "Coming soon": a Claude Code hook setup that reads your `CLAUDE.md` and points out rules that would be more reliable as hooks. It was the only item on that list, and no release date accompanied it. The directory organizes its examples one folder per hook, each with the script or scripts, a `settings.json` snippet that registers the hook and a README. The repository presents its Claude Code setups as personal ones shared as-is, not as recommendations.